During code review at a real-estate software firm, a senior engineer notices that the app stores a pointer to its Zoom video area and never clears it. She asks what happens to that pointer when the host ends the meeting.

The Zoom Windows Meeting SDK can destroy containers on its own, and a meeting ending is one such case. In Custom UI mode (`ENABLE_CUSTOMIZED_UI_FLAG`), it announces this through the `ICustomizedUIMgrEvent` callbacks: `onVideoContainerDestroyed`, `onShareRenderDestroyed` and `onImmersiveContainerDestroyed`.

The partner-built Zoom plugin's Virtual Method Implementation Guide (anthropics/knowledge-work-plugins, for SDK v6.7.2.26830) warns: "You MUST null out your pointers in these callbacks to avoid dangling references". A dangling reference is a pointer to an object that no longer exists. The reviewer therefore asks the author to set the stored video container pointer to null inside `onVideoContainerDestroyed`, and to do the same in the other two callbacks for any pointers the app keeps to those objects.